Say an async call in the Claude Messages API has a progress update reading "Step 2 done." and, with no response from Claude in between, a newer result reading "Step 3 done." with `status: "completed"`. Replace the pair with a single block that holds both outputs and the newer `status`:

```json
{
  "type": "tool_result",
  "tool_use_id": "<id of the tool_use block>",
  "status": "completed",
  "content": "Step 2 done. Step 3 done."
}
```

Had the earlier result been final, the newer one would be dropped instead. Either edit resolves the 400 error `each tool_use must have a single result`.